**RTMS bot and Meeting SDK bot: authentication and joining**

A Zoom RTMS (Real-Time Media Streams) bot authenticates through a REST API trigger plus a webhook, according to the comparison in the Zoom plugin of Anthropic's knowledge-work-plugins repository. It has no dependency on participants, and the comparison marks join retry logic as "Not applicable (webhook-based)". A Zoom Meeting SDK bot uses a JWT plus an OBF token and needs the owner to be present, so retry logic is required for it.